# Availability sheet: session threads in Claude Managed Agents

A session thread is the place where one agent of a multiagent session does its work. This sheet lists where the feature runs, which models it accepts and how session data is retained.

## Release status

Requests need the beta header `managed-agents-2026-04-01`.

| Platform | Status |
| --- | --- |
| Claude API | beta |
| Amazon Bedrock | beta |
| Claude Platform on AWS | beta |
| Claude Models on Google Cloud (Anthropic managed) | beta |

Moving between these four platforms does not change the release status.

## Supported model IDs

| Family | IDs |
| --- | --- |
| Fable | `claude-fable-5-2`, `claude-fable-5-1`, `claude-fable-5` |
| Mythos | `claude-mythos-5-2`, `claude-mythos-5-1`, `claude-mythos-5`, `claude-mythos-preview` |
| Opus | `claude-opus-5-6`, `claude-opus-5-5`, `claude-opus-5`, `claude-opus-4-8`, `claude-opus-4-7`, `claude-opus-4-6`, `claude-opus-4-5-20251101` |
| Sonnet | `claude-sonnet-5-6`, `claude-sonnet-5-5`, `claude-sonnet-5`, `claude-sonnet-4-6` |
| Haiku | `claude-haiku-5-5`, `claude-haiku-4-5-20251001` |

Twenty IDs are supported. Two of them carry a date suffix, `claude-opus-4-5-20251101` and `claude-haiku-4-5-20251001`, and the others do not.

## Data retention

Zero data retention (ZDR) is not available for Managed Agents. The single exception is self-hosted Managed Agents under Legacy ZDR. A session is a stateful resource, so its transcript stays stored until you delete it.